A bakery owner gets a message that the fare she was watching has dropped, and she decides to buy. She has her card out and asks where in the plugin she should enter it.

The plugin is SlickTrip for Claude, and she does not pay there. SlickTrip does not sell tickets and takes no payment. When a user is ready to buy, it lists the sellers currently offering that itinerary or stay, then hands the user to the airline's or seller's own checkout.

So the baker asks for the sellers of her itinerary, picks one from the list, and pays at that airline's or seller's checkout. A hotel stay works the same way. The plugin's tool list includes `booking_options` and `hotel_booking_options`.